List RBAC Role Permissions, the beta Claude API endpoint at `GET /v1/organizations/rbac_roles/{rbac_role_id}/permissions`, can return three specific error codes in addition to the general HTTP errors that any method can return. Each code is the value of `error.details.error_code` in the response body:

- `organization_type_not_supported`, with HTTP status 400
- `parent_organization_required`, with HTTP status 400
- `rbac_role_not_found`, with HTTP status 404

The RBAC Roles API is available to Claude Enterprise organizations only.